**Q: What kinds of mock connector does launch-your-agent offer?**

Two. Anthropic's launch-your-agent skill, a Claude Code skill for building on Claude Managed Agents, uses mocks to stand in for connectors such as Slack or email that can't be wired in the current session.

The first is the outbox mock, which is the default. The agent writes each action it would have taken to a JSON file, and this style works unattended and on deployments.

The second is the custom-tool mock, meant for when the founder wants to feel the interaction live. The agent calls a `custom` tool defined on it, and those calls are answered in-session with stubbed results.